The AdWhispr Ads & Marketing Agent plugin, listed in the Claude marketplace, connects to the user's own advertising accounts on Meta (Facebook and Instagram), Google, TikTok, X, ChatGPT Ads and LinkedIn. Its listing says these connections provide real spend, clicks and conversions. For Google Search, the listing adds keyword-level diagnostics.